Shoppers ask a bicycle-parts store's bot which chain fits their bike and whether it is in stock. The Java code, running on `Model.CLAUDE_OPUS_5_6`, handles one lookup, sends back the answer and prints whatever comes next, which is sometimes not the final reply.

Claude can ask for more tools (app functions it is allowed to request) after it receives tool results, so a single round is not enough. With the beta messages API of the Anthropic Java SDK, a hand-written handler repeats while the stop reason is `BetaStopReason.TOOL_USE`, gathering the calls from the response content on every pass:

```java
while (response.stopReason().map(BetaStopReason.TOOL_USE::equals).orElse(false)) {
    List<BetaContentBlockParam> toolResults = response.content().stream()
        .flatMap(contentBlock -> contentBlock.toolUse().stream())
        .map(toolUseBlock -> BetaContentBlockParam.ofToolResult(BetaToolResultBlockParam.builder()
            .toolUseId(toolUseBlock.id())
            .contentAsJson(callTool(toolUseBlock))
            .build()))
        .toList();

    createParamsBuilder
        .addMessage(response)
        .addUserMessageOfContentBlockParams(toolResults);

    response = client.beta().messages().create(createParamsBuilder.build());
}
```

`response` is a `BetaMessage`, `createParamsBuilder` builds the request, and `callTool` is the store's own method.